Switching direction is the fix when the Claude Compliance API finds a page too large during a newest-first (`order=desc`) read of a local session, one that runs on a user's machine. Drop `page`, omit `order` or set it to `asc`, and call `GET /v1/compliance/apps/sessions/local/{session_id}/messages` from the start. Allow a request timeout of 5 minutes or more, and keep following `next_page` until its value is `null`. Lowering `limit` does not reliably prevent the failure. These steps apply to the 400 whose `error.details.error_code` is `transcript_page_read_limit_exceeded`.